An IT coordinator keeps a spreadsheet of the Claude add-ons her company's staff use, with one column for the actions each add-on can perform. She has reached the row for the Vanguard entry and needs the exact names to type in.

For Vanguard Advisor Tools, the column holds a single entry. The connector's listing in the Claude marketplace shows one tool:

```
get_model_portfolios
```

A single retrieval tool matches the connector's described job, which is to bring Vanguard's model portfolio data into Claude. Given a need to solve for a target portfolio, the connector returns detailed model portfolio data, including expense ratios, asset class, start date and portfolio characteristics. In her notes column she can add the listing's stated scope: the connector is read-only and exposes only publicly available US model data.